**What Claude Tag checks before adding an Enterprise Server repository to a DM**

*Q: I have push rights on the repo, my GitHub Enterprise account is connected, and Claude still won't add it in our direct message. What else is it looking for?*

Push access is one of two conditions. Claude Tag adds a repository from a registered GitHub Enterprise Server host to a one-to-one direct message session only when both of these are true:

* The sender's GitHub Enterprise account has push access to the repository.
* The installation of your organization's GitHub App on the instance includes the repository.

Since you meet the first condition, check the second: whether the app your organization created on the instance is installed with that repository included. The reverse case fails too, because an included repository isn't added for a sender who lacks push access.